Filling in a launch checklist for a hotel booking chatbot, a product lead adds a line that reads "file a request for Anthropic's safeguards program and wait." The chatbot is resold to hotel chains and runs on Claude Models on Google Cloud (Anthropic managed).

If her company is an approved company, that line can go. On Claude Models on Google Cloud (Anthropic managed) and on Claude Platform on AWS, approved companies make no access request for Enterprise Frontier Safeguards (EFS).

Two items replace it. First, an admin accepts the terms, starting from the **Open Verification Portal** button on the Claude Console's Grants or Programs page. Second, the company asks its Anthropic account team for the rest of the setup, and holds off on those steps until the team confirms that the organization can offer EFS to its customers.